The video bot example in the Zoom plugin's Windows Meeting SDK guide follows a fixed order. `InitSDK` comes first, with `strWebDomain` set to `L"https://zoom.us"`. Authentication follows: `CreateAuthService`, an auth event listener that triggers `JoinMeeting`, and `SDKAuth` with a JWT in `AuthContext.jwt_token`. A Windows message loop then runs, and `CleanUPSDK()` ends the program.

```cpp
InitParam initParam;
initParam.strWebDomain = L"https://zoom.us";
InitSDK(initParam);

SDKAuth();

MSG msg;
while (GetMessage(&msg, nullptr, 0, 0)) {
    TranslateMessage(&msg);
    DispatchMessage(&msg);
}

CleanUPSDK();
```